**Confirming that a revocation ended a connection**

HTTP 200 from the Claude Platform OAuth (beta) revocation endpoint doesn't prove that a connection ended. The same status accompanies a request that named an unknown token or ID, named one owned by another app, targeted a connection that was already over, or ended only a token. Those cases all yield an empty list with no explanation. A request that did end a connection reports its ID in `revoked_connection_ids`:

```json
{"revoked_connection_ids": ["ocon_01HV9Z"]}
```